JWT validation is what a Claude for Office bootstrap endpoint (the admin-hosted handler returning per-user config) must perform on the Entra token before trusting it when the manifest sets `entra_sso=1`. The `aud` claim must be the add-in's default app ID, `c2995f31-11e7-4882-b7a7-ef9def0a0266`, or the admin's own app GUID if `graph_client_id` is set in the manifest; anything else means the token wasn't minted for this purpose. The `iss` claim must be `https://login.microsoftonline.com/<YOUR_TENANT_ID>/v2.0`, and other tenants are rejected. The `exp` claim must show that the token has not expired.